**MCP revision 2026-07-28 and Streamable HTTP**

Revision 2026-07-28 of the Model Context Protocol (MCP) changed how the Streamable HTTP transport behaves. The changes included two removals: the GET stream endpoint was taken out, and so were protocol-level sessions. Because the transport's behavior differs from what earlier revisions defined, clients must ensure that they handle backwards compatibility correctly.